**`Message too large for cross-session delivery`**

Claude Code shows this refusal when Claude's cross-session message, sent to another of your sessions on the same machine, is too long. The limit on the serialized message is 1,048,576 characters, and the receiving session gets nothing. The refusal appears in the sending session's tool result, not as a terminal banner, and it names both sizes:

```text
Failed to send to api-worker: Message too large for cross-session delivery: the serialized message is 1,203,844 characters and the limit is 1,048,576.
```

Resending the same text fails the same way.